**Worked example: will the mugs run out?**

A shop owner asks an inventory agent, "Will product MUG-7 sell out before a reorder lands?" The agent runs on Claude Opus 5.6 through the Messages API and has one tool, `get_record`, which fetches a product or supplier record by ID. The case is invented for teaching. It compares two ways the same turn could unfold.

*Shared start.* Claude thinks, then calls `get_record` for MUG-7. The record shows 140 units in stock and weekly sales of 20, 35 and 61.

*Path A, thinking once.* All reasoning happened at the start of the turn, before any data arrived. Claude goes straight to `get_record` for supplier SUP-2, learns that the lead time is 2 weeks, and replies that the stock should last those 2 weeks.

*Path B, interleaved thinking.* Here Claude may reason about each tool result before its next call or its answer. After the product record, it notes that sales are climbing, so an average would understate demand. It then makes the same SUP-2 call. With the 2-week lead time in hand, it thinks again, works out that 2 weeks of such growth need more than 140 units, and answers that MUG-7 is likely to sell out in the second week.

*What differs.* Both paths make two identical calls, because Claude can chain tools with or without interleaved thinking. The feature moves where thinking appears, which lets the plan change in response to findings instead of staying fixed at its first version.

*What is not guaranteed.* Path B shows thinking after both results, but a real run may not. Interleaved thinking belongs to adaptive thinking, so Claude Opus 5.6 judges for itself whether a given result deserves more thought.